Maren runs a small interior design studio, and her team keeps every job, task and deadline in one project management system. She already works with Claude through the day and wants it to reach that data directly, so she stops copying task lists into chats by hand.

Her system is Zoho Projects, and Anthropic's Claude marketplace has a listing for it at claude.com/marketplace/plugins/zohoprojects. The listing describes an MCP connector, meaning a link that gives an AI assistant a set of tools for working with an outside service. Its stated purpose is to "Control Zoho Projects data and task operations through MCP tools."

To set it up, Maren opens that marketplace page and selects "Add to Claude", which opens in a new tab.